Halfway through an afternoon of tweaking the Modal demo from anthropics/claude-quickstarts, Olena has changed a credential once and the code twice. She is unsure which changes take effect without pushing the app again.

The answer depends on what she edited. A change to either Python file, `modal_sandbox_webhook.py` or `sandbox_runner.py`, needs a redeploy. A change to only the Modal secret, `self-hosted-sandboxes-secrets`, does not, because secrets are read when a container starts. If she wants a clean slate while iterating, she stops the app before redeploying:

```sh
modal app stop self-hosted-sandboxes
modal deploy modal_sandbox_webhook.py
```